A piano teacher named Odile notices something odd on her Android phone. Claude drafted a lesson event for her calendar without requesting any access, yet when she typed "What meetings do I have tomorrow?" a prompt appeared requesting access.

Both behaviors are expected in Claude for Android, because reading and writing a calendar are treated differently. Claude needs her permission to read the calendar and view events, which is what checking tomorrow's schedule or finding a free slot involves. Writing to the calendar or drafting events can happen using just the system UI, the phone's own interface, with no permissions required.

To get schedule answers, Odile approves the prompt with Allow once or Always allow. Calendar help is supported on all Claude plans, though the ability to edit an event depends on her ownership of it.